**Large tool catalogs and on-demand loading**

An application built on the Claude API describes each of its tools with a definition: a name, a description and an input schema. In the simple arrangement, every definition enters the context window at the start of the request. That arrangement runs into two separate problems as the library grows.

The first problem is space. A typical setup that connects several servers, such as GitHub, Slack, Sentry, Grafana and Splunk, can spend about 55k tokens on definitions before Claude has done any work on the user's request.

The second problem is choice. Claude becomes less reliable at picking the right tool once more than 30–50 tools are available to it.

Claude Platform addresses both problems with the tool search tool, a stable feature on Claude 4.5 and later models. It lets Claude work with hundreds or thousands of tools by finding and loading them on demand. The developer marks most tools as deferred, meaning that they stay out of the context until they are needed. At the start, Claude's context holds only the tool search tool and whichever tools were left non-deferred. When a task calls for something else, Claude searches the catalog and loads the matches.

The effect on each problem follows from this mechanism. A given request usually needs only 3–5 tools, so loading just those typically cuts the token cost of definitions by over 85 percent. Because Claude chooses from a small, relevant set instead of the whole library, selection accuracy stays high even when the catalog contains thousands of tools.